**Q: Shipping a slash command with a Claude Code plugin. Which folder, and how does it show up?**

Put it in `plugin-name/commands/`, where `plugin-name` stands for your plugin. The command-development skill in Anthropic's plugin-dev plugin calls these plugin commands: Markdown prompt files that are bundled with a plugin. A plugin command is available when its plugin is installed. In `/help` it carries the label "(plugin-name)", whereas project commands are labeled "(project)" and personal commands are labeled "(user)". The skill gives plugin-specific functionality as the use for this location, leaving team workflows to project commands and personal workflows to personal commands.